Subtitle-timing code at a film post-production shop is intricate enough that the lead developer wants Claude Fable 5.2, the frontier model, but she has no idea what a run would cost.

The answer depends on effort, the Claude Platform setting that trades cost for intelligence. On Anthropic's internal agentic-coding benchmark, Claude Fable 5.2 alone ran all 370 repository tasks once each at `low`, `medium`, and `high`. At `low` it scored 88.9% for $1.05 USD per attempt. At `high`, its default on the Messages API, it scored 93.5% for $5.39 USD. Its single `medium` run was costlier than Claude Opus 5.5 at that model's default, which cost under two thirds as much per attempt.

Leaving effort unset on the Messages API gives her the `high` level, about five times the per-attempt cost of `low`. Setting `low` explicitly is the cheaper first trial.